**Q: Working, Watch, Problem: what are the exact rules in the ad-manager skill?**

A: The diagnostics reference of the ad-manager skill in Anthropic's Small Business plugin measures cost per result against the account's own trailing 90-day average.

- **Working:** cost per result is within 15% of that average or better, and volume is steady or rising.
- **Watch:** cost per result is 15-40% worse, or frequency (times the average person saw the ad) is above 3, or volume has fallen two weeks running.
- **Problem:** cost per result is more than 40% worse, or the campaign has been spending with zero results for 14+ days.

A fourth status, No verdict, covers campaigns with no conversion tracking or with data below the minimum volume.